In a shared Claude project, the choice to add a file from Google Drive is disabled, because it works only in private projects. In a private project, a Drive document can join the project knowledge that Claude draws on when chatting there. The document is picked by pasting its URL or searching recently accessed documents. To reach that picker, click the "+" button in the project's Files section and select "Drive."